**How to Enable SharedArrayBuffer and Send HD Video with the Zoom Video SDK**

These steps follow the HD Video Resolution guide in the partner-built Zoom plugin for Claude. SharedArrayBuffer (SAB) is a browser feature that the guide lists as required in Zoom Web SDKs for four things: sending 720p video, Virtual Background, gallery view with multiple videos, and background noise suppression. An app without SAB sends at 360p at most, renders only one video, and has no virtual background or noise suppression.

**Step 1. Send the Cross-Origin Isolation headers.** SAB requires two headers from your server, `Cross-Origin-Opener-Policy: same-origin` and `Cross-Origin-Embedder-Policy: require-corp`. In Express.js, middleware sets them:

```javascript
app.use((req, res, next) => {
  res.setHeader('Cross-Origin-Opener-Policy', 'same-origin');
  res.setHeader('Cross-Origin-Embedder-Policy', 'require-corp');
  next();
});
```

On Nginx, two directives do the same job:

```nginx
add_header Cross-Origin-Opener-Policy same-origin;
add_header Cross-Origin-Embedder-Policy require-corp;
```

**Step 2. Confirm the browser version.** The guide's minimums for SAB support are Chrome 68+, Edge 79+, Firefox 79+, Opera 73+, and Safari 15.2+ on macOS along with iOS 15.2+. It adds a caution that Safari requires newer versions and may have limitations.

**Step 3. Start video with HD turned on.** In the Zoom Video SDK, capture begins with `startVideo`:

```javascript
await stream.startVideo({
  hd: true,           // Enable 720p
  fullHd: true,       // Enable 1080p (if supported)
  captureWidth: 1280,
  captureHeight: 720
});
```

The `hd` option switches on 720p. The `fullHd` option switches on 1080p only where that resolution is supported.